Platforms that hold their customers' Claude API keys can retire those keys gradually instead of all at once. For each customer, the stored key stays in use until a connection ID for that customer's Claude Console organization has been saved. Requests are then marked as customer-paid, and only after that is the key deleted, with a notice to the customer confirming the deletion. Both methods can be offered side by side during the transition to linked billing, Anthropic's beta feature for billing a platform's customers directly.